**Claude Opus 4.5 and 4.1 migrations: context window and tool input**

The context window grows from 200k to 1M tokens when code moves from Claude Opus 4.5 or 4.1 to Claude Opus 5.6, and no beta header is involved. The same migration affects tool calls. Claude Opus 5.6 might escape Unicode characters or forward slashes differently, so read each call's `input` (C# and Go: `Input`) with a standard JSON parser. Python's `json` module shows why:

```python
import json

json.loads('"docs\\/a.txt"') == json.loads('"docs/a.txt"')  # True
```